Priya runs a support chatbot that streams Claude's replies through Amazon Bedrock, and she built a small dashboard fed by an extra event that appeared in those streams. After she upgraded the Anthropic Python SDK from `0.x` to v1, replies still streamed normally, but the dashboard went flat.

The change is in how v1 handles Bedrock streams from `AnthropicBedrock` and `AsyncAnthropicBedrock`. The `0.x` versions yielded every streaming event that the Bedrock API returned. Version 1 skips unknown streaming events, so her loop never receives them. The only known case this affects is the `amazon-bedrock-invocationMetrics` event, which is the one her dashboard read.

Any branch in her code that waits for `amazon-bedrock-invocationMetrics` no longer runs on v1. The SDK's maintainers ask users who made use of this event to open an issue, so Priya files one describing what her dashboard needed.